**How to write a Claude agentic loop by hand in Python**

An agentic loop keeps calling the Claude API until Claude stops asking for tools. This version uses the Anthropic Python SDK. It takes your tool definitions as `tools`, the conversation as `messages`, and a function `run_tool` that executes a tool by name.

```python
import json
import anthropic

client = anthropic.Anthropic()

def run_agent(tools, messages, run_tool):
    response = client.messages.create(
        model="claude-opus-5-6", max_tokens=1024, tools=tools, messages=messages
    )
    while response.stop_reason == "tool_use":
        tool_results = []
        for block in response.content:
            if block.type == "tool_use":
                result = run_tool(block.name, block.input)
                tool_results.append({
                    "type": "tool_result",
                    "tool_use_id": block.id,
                    "content": json.dumps(result),
                })
        messages.append({"role": "assistant", "content": response.content})
        messages.append({"role": "user", "content": tool_results})
        response = client.messages.create(
            model="claude-opus-5-6", max_tokens=1024, tools=tools, messages=messages
        )
    return response
```

1. Send the first request with the tools and the messages.
2. Test `stop_reason`, and continue for as long as it equals `"tool_use"`.
3. Walk through all of `response.content`. A response can contain more than one `tool_use` block (parallel calls), and the blocks can name different tools, so dispatch each on `block.name` with `block.input`.
4. Build one `tool_result` per call, copying `block.id` into `tool_use_id` so that each output is tied to its request.
5. Append Claude's response as an assistant message, then append a single user message containing every result.
6. Call the API again with the longer conversation.

Once `stop_reason` has some other value, the loop exits and the text blocks of the last response can be printed.